**Four mistaken beliefs about programmatic tool calling, corrected**

Programmatic tool calling is a Claude API feature in which Claude writes Python code that calls the developer's tools from inside a sandboxed code execution container.

*"Once the script starts, my server has nothing left to do."* The application still produces every tool result. Each time the sandboxed code reaches a tool function, execution pauses and the API returns a `tool_use` block. The script stays paused until the developer provides the result, and only then continues.

*"Claude reads each result that I send back."* Intermediate results are delivered to the running code and are not loaded into the context window. The script can filter or aggregate a large payload, and Claude receives the final output after all code execution completes. The token savings come from this arrangement.

*"The calls have to run one after another."* A tool that allows a code execution caller is exposed to the script as an async Python function. The script uses top-level `await` on it, and independent calls can run in parallel through `asyncio.gather`.

*"A model that accepts the tool version supports the feature."* Programmatic tool calling requires the code execution tool at version `code_execution_20260120` or later, but accepting that version is not proof of support. Claude Haiku 4.5 accepts `code_execution_20260120` and later versions and still does not support programmatic tool calling. To check a model before sending a request, read its `capabilities.code_execution.supported` value from the Models API.